**An early exit while background work is still running**

A test run may still be in progress when a Claude Messages API response brings an async tool loop to a halt before the task is done. The application has to plan for that exit. In Anthropic's tutorial program, cleanup code runs whenever the loop stops: it adds unsent final results to `messages`, stops the work of each running call, and ends each of those calls with a `failed` result, all without sending a request. One cause of such an exit is the response's stop reason, and two values that cut the loop short are `refusal` and `max_tokens`.